# Decision guide: change, clear or remove in Claude Tag

An administrator adjusting Claude Tag in Slack through the beta API has three tools with very different reach.

**To change one setting,** send a partial update. `POST /v1/organizations/claude_tag/slack_channels/{id}` updates a channel and `POST /v1/organizations/claude_tag/slack_workspaces/{id}` updates a workspace. Whatever the request leaves out stays as it is. The update is all or nothing, since one refused value prevents every setting in the request from being stored. Group direct messages accept no settings, and updating one returns 400.

**To go back to the inherited value,** send the setting as null in the same update. Null clears it, and the channel or workspace inherits it. To confirm the result on a channel, read it with Get Slack Channel and check `sources`, which names the settings level behind each value whether or not `include_inherited` is set. The source is what distinguishes an inherited value from the channel's own, and a null check does not.

**To delete a channel's Claude Tag data,** use `DELETE /v1/organizations/claude_tag/slack_channels/{id}`. Stored settings and Bundle Targets go immediately. Sessions, transcripts, memory, routines and artifacts published from the channel follow in the background. The loss cannot be reversed, although Slack's own channel and messages are untouched.

**To keep Claude out of a channel,** do not rely on removal. Removing the channel erases its own `enabled: false` together with its other settings. Inheritance resumes, and Claude's next use of the channel can set it up again with a new identifier. The channel's own `enabled: false` stays in place only while the channel remains set up.